When Anthropic asks a Claude user or an organization to verify identity, an outside partner is involved in the check. Anthropic chose that partner for strong technology, privacy controls, and security safeguards. The company is Persona Identities, often shortened to Persona, and it supports both individual identity verification and business verification on Claude.